A startup CTO has to tell his board how the team's content marketing agents will become good enough for enterprise customers. He wonders whether any company in the field has said what helped it get there.

AirOps has. In the description of its Code w/ Claude 2026 session, "How AirOps chases friction to build AI products with Claude," the company named engineering a harness that clears the enterprise quality bar as one of the two harder problems in shipping agents into content marketing. It then credited its tools: "Claude Managed Agents and the Claude Agent SDK let us iterate fast enough to hit that bar."

The benefit AirOps pointed to was speed of iteration. The CTO can cite the statement as AirOps' own account of building AirOps Next (Quill, Playbooks, Inbox), and he can watch the session recording for the lessons the company shared.